**What the settings look like for expiring gateway tokens**

An agricultural cooperative has built a crop advisory agent on a self-hosted Claude Managed Agents server. Its developer already has two addresses: a service that signs statements about the caller, and the cooperative's OAuth token endpoint. The open question is how to write both into the server's settings file so that the model gateway gets short-lived tokens.

Replace the existing `credentials` block with the `oauth_exchange` supplier:

```yaml
inference:
  credentials:
    supplier: oauth_exchange
    assertion:
      url: "https://app.example.com/assertion"
      auth: { type: mtls, cert_file: /etc/callback/client.pem, key_file: /etc/callback/client.key }
    exchange:
      token_url: "https://login.example.com/oauth2/token"
      grant_type: "urn:ietf:params:oauth:grant-type:jwt-bearer"
```

`assertion.url` points to the callback you build, which returns a signed statement, usually a JWT. `assertion.auth` is how the server authenticates to that callback, here with a client certificate. `exchange` names the token endpoint that trades the statement for the access token sent to the gateway. Restart the servers after the edit.